**How fast can my automation update plugin marketplaces?**

*I run a job that updates marketplace defaults while another job makes other plugin changes. I've been budgeting each endpoint separately. What's the throughput cap on marketplace updates?*

Budget the two jobs together. The Update Plugin Marketplace endpoint (`POST /v1/organizations/plugin_marketplaces/{marketplace_id}`) allows 60 requests per minute per organization, and that allowance is shared by every Plugins API request that creates, changes, or deletes something. Writes from your second job therefore draw on the same 60 as the marketplace updates. Because the limit is counted per organization, it covers the combined write traffic of both jobs. The Plugins API is available to Claude Enterprise organizations only, excluding those with HIPAA readiness enabled.